**Models supported by OpenTelemetry tracing in the Anthropic SDK**

OpenTelemetry with the Anthropic SDK, a stable feature that traces the SDK's requests and tool uses as spans, supports the following 20 models:

`claude-fable-5-2`, `claude-mythos-5-2`, `claude-fable-5-1`, `claude-mythos-5-1`, `claude-fable-5`, `claude-mythos-5`, `claude-mythos-preview`, `claude-opus-5-6`, `claude-opus-5-5`, `claude-opus-5`, `claude-sonnet-5-6`, `claude-sonnet-5-5`, `claude-sonnet-5`, `claude-haiku-5-5`, `claude-haiku-4-5-20251001`, `claude-opus-4-8`, `claude-opus-4-7`, `claude-opus-4-6`, `claude-sonnet-4-6` and `claude-opus-4-5-20251101`.